# Mock interview: budgeting searches in a Claude agent loop

*The candidate is designing a loop on the Claude Messages API with the web search tool.*

**Interviewer:** How would you pick `max_uses`?

**Candidate:** It limits searches per turn, so I match it to the work. A question about a single fact typically takes one to three searches. Comparing things or researching many entities can need ten or more. I leave some slack, because a failed search is charged to the limit too.

**Interviewer:** What does hitting the limit look like?

**Candidate:** For direct calls, the `web_search_tool_result` comes back as an error with code `max_uses_exceeded`. For calls made from code execution, as in dynamic filtering where Claude's code sifts the results, the code execution run ends with an error.

**Interviewer:** Your loop sends a follow-up request. Is the counter fresh?

**Candidate:** Not when the request continues the turn, meaning it resumes after `pause_turn` or its last message consists solely of `tool_result` blocks. Prior searches carry over, except ones Claude ran from code execution through dynamic filtering. Resumable Messages, a beta feature, differ: resuming with a resumption token makes the cap per request, so the turn may overshoot it.

**Interviewer:** You're on `web_search_20260318` with `"response_inclusion": "excluded"`, which strips search blocks that finished code has already consumed. Could that remove something the follow-up needs?

**Candidate:** No. The API always returns direct search results complete, and does the same for code execution calls that paused before finishing, so that I can send them back in the next request.